**Q: I'm writing my first MCP server. Is there a place in the tool definition where I can tell clients extra things about a tool, like whether it changes anything?**

Yes. In the Model Context Protocol (MCP) specification, version 2026-07-28, a `Tool` definition has an optional `annotations` field, and its type is the `ToolAnnotations` interface. That interface holds additional properties describing the tool to clients. The field sits next to `name`, `description` and `inputSchema`:

```json
{
  "name": "get_current_time",
  "description": "Returns the current server time",
  "inputSchema": { "type": "object", "additionalProperties": false },
  "annotations": { "readOnlyHint": true }
}
```

You can leave `annotations` out entirely, since it is optional. Everything inside it is a hint, with no guarantee that it matches the tool's real behavior, and clients should never base tool use decisions on annotations from untrusted servers.